**I thought the system prompt was the cache-friendly part of a Claude request. So why did my cache misses start when I updated `system` on turn 20?**

It is cache-friendly only while it stays unchanged. In the Claude Messages API, the top-level `system` field sits ahead of every message, so it belongs to the stable prefix that prompt caching reuses on later turns. Editing it mid-session changes the very beginning of the prompt, which invalidates the cache for everything that follows.

That makes `system` a good home for instructions known at the start and a poor one for instructions you discover later. For the latter, on a supported model such as `claude-sonnet-5-6`, append a `{"role": "system"}` message to `messages` where the instruction becomes relevant.